**Knowing when the ball is in your court**

A school scheduling app uses Claude Managed Agents to rearrange timetables while staff keep messaging the agent. One call needs an administrator's confirmation, another needs room data from the app, and a third is handled by the team's worker in a self-hosted sandbox. The developer wants a clear rule for which calls are his side's responsibility.

Async tools, in beta on select models and enabled by setting `async_tools` to `{"type": "enabled"}` at session creation, has a term for this. A call "waits on you" while it needs a confirmation or a result from your application or, in a self-hosted sandbox, from your worker.

All three of his calls match until the confirmation or result is supplied. The term has a practical consequence: each call that waits on you has to be answered when its event arrives.